The Security Guidance plugin from the Claude marketplace runs automatically as a pre-tool hook, meaning that it acts before Claude's edit operation goes through. It needs no commands from the user. When Claude attempts to write code containing potentially unsafe patterns, the user sees a warning with specific remediation advice before the edit proceeds.